testdino-manual-tests, the TestDino plugin skill for creating, updating, and browsing manual QA test cases and suites, includes a list of common filters that it takes from the TestDino docs. There are eleven of them: search, suite, status, priority, severity, type, layer, behavior, automation status, tags, and flaky flag.